`content_block_start` is the Claude API stream event that marks the beginning of a new content block, a unit of output such as thinking or text. Its `event.content_block.type` field names the kind of block, for example `"thinking"` or `"text"`. TypeScript code can use it to print a header ahead of the block's deltas.

```typescript
// stream comes from client.messages.stream(...)
for await (const event of stream) {
  if (event.type === "content_block_start") {
    switch (event.content_block.type) {
      case "thinking":
        console.log("\n[Thinking...]");
        break;
      case "text":
        console.log("\n[Response:]");
        break;
    }
  }
}
```